**Identifying the Claude Console organization that was created**

Two fields can tell you which Claude Console organization a `platform_organization_created` record refers to when you read `GET /v1/compliance/activities` in the Claude API. The older one, `created_organization_id`, uses IDs like "org_01HX..." and is deprecated. Its replacement gives the organization's UUID, but it is optional and was left unset on events that predate it, so code reading historical records must allow for it to be missing. That preferred field is `created_organization_uuid`.